**Turning on web search in Claude for Government**

*Q: I assumed web search was on out of the box, but our members don't have it in Claude for Government. What did we miss, and will Claude search on its own once it's enabled?*

Web search is off by default in Claude for Government, so an administrator has to enable it. In the web portal, open Config under Settings and find Web search under Integrations. Turn it on, save, and then acknowledge how search works.

The setting called Require approval for each search stays on, so members approve every search. You don't need to push the change, because Claude Desktop checks for Config changes at launch and while it runs.